**What should our in-app error message say when billing a customer fails with `linked_organization_spend_limit_reached`? I was going to write "Raise your cap."**

That wording would sometimes mislead them. In Linked billing, a beta feature of Claude Platform, this error has three possible causes: the spend cap that the customer has for your app, their organization's **Monthly spend limit**, or a lack of credit that can pay. The error gives no hint of which applies, and your app can't read the customer's cap or how much of it is used.

Point them at all three. For example: "Please check your spend cap for this app, your organization's Monthly spend limit, and your credit."